**Q: A coworker said I should "set up a design system" in Claude. What does that actually do? Do I have to write out every brand rule by hand?**

You don't have to type the rules out. A design system in Claude captures your brand's colors, typography, components, and layout patterns, and Claude then applies them to every new design and deck. Claude extracts those elements from assets you provide, such as a codebase, a slide deck, or other design references. Your job is to supply material that already shows the brand. Design systems are in beta on Pro, Max, Team, and Enterprise plans, and on Enterprise they stay off until an owner turns them on.